Tomasz is a 34-year-old delivery driver who uses Claude on his breaks to plan meals and tidy up emails. One day he is asked to prove how old he is before he can go on, even though he already said he was an adult when he signed up.

This request is Claude's age verification step. Confirming an age of 18 or over at account setup is not always the end of the matter: when Anthropic detects signals that a Claude user may be under 18, it asks that user to verify their age. Verification comes first, and continued use of Claude comes after it. Tomasz completes the check with a third-party provider, either Yoti or Persona, and his account is reinstated if he passes.